Exporting traces from self-hosted Claude Managed Agents has a side effect on outbound headers in release 0.20.0 that 0.18.0 didn't have. A downstream service with a strict header policy, whether a model gateway or an MCP server, can receive a caller-supplied header alongside `traceparent` that it doesn't yet know. Add that header to what the service accepts. Its name is `tracestate`.